**`gateway.extraVolumes` and `gateway.extraVolumeMounts`**

These two values in the Helm chart for MCP Tunnels (private beta) mount additional files that the MCP Gateway's config refers to. The MCP Gateway is the component from Anthropic that routes tunnel requests to MCP servers in your private network. A typical case is a CA bundle: when the gateway config sets `upstream.tls.ca_file`, the bundle that field names is mounted through `gateway.extraVolumes` and `gateway.extraVolumeMounts`.